Someone who wants to reach Firestore databases, collections, and documents through a Claude plugin, both connecting to them and working with them, can find one for that purpose in the plugin marketplace on claude.com. The plugin is called Firestore Native, and its marketplace entry shows the "Anthropic verified" mark.